The `DELETE` endpoints of the Claude Compliance API for chats, files, projects and code artifacts require their own scope, `delete:compliance_user_data`. It is kept apart from `read:compliance_user_data` so that read-only audit keys cannot delete content. A Compliance Access Key without it receives a 403 `permission_error`:

```text
Missing required scopes. Got: ['read:compliance_user_data'] Needed: ['delete:compliance_user_data']
```

Since a key's scopes can't change after creation, the fix is a new key with the delete scope selected.